An instructor preparing a cloud computing course wants a slide on using Claude through AWS. He expects a student to ask which option leaves the data processing with AWS itself, and what sort of company would pick it.

That option is Claude on Amazon Bedrock. It keeps AWS as the data processor and operates within the AWS boundary. Anthropic describes it as a good fit for two kinds of companies: those that have strict regional data residency requirements, and those that need their data processed exclusively within AWS's infrastructure. The instructor can contrast it with the Claude Platform on AWS, which Anthropic operates and whose data is processed outside the AWS boundary. Claude remained available on Amazon Bedrock when the Claude Platform on AWS became generally available on May 11, 2026.